Moving an end customer's user profile from one Anthropic organization to another starts with unlinking, because a Claude Platform profile can't be tied to two organizations. An admin or owner of the organization that holds it now removes it under **Linked accounts** in the Verification Portal, and your platform afterward creates and sends a fresh enrollment link. Trying to link before that fails with **This partner profile is already linked to a different organization**.